For every trade-in, a used-car dealer's intake tool gives Claude a huge photo of the dashboard and a PDF of service records full of mileage tables. The tool needs only the odometer reading and the average distance between oil changes, yet input costs are high.

The two file types call for different handling on the Claude API. Images should be downscaled to what the task needs, which here means a size where the odometer digits stay readable. Tables and PDFs can go through the Files API plus code execution, so the mileage figures are extracted and averaged in the sandbox, the environment where the code runs.

That route pays off only when there is something to extract or compute. If the dealer attached a short handwritten note just for Claude to read, the code execution sandbox would only add tokens.